A biotech lab's developer is retiring a project and wants its Slack channel to fall back to the standard Claude behavior. The script sends `null` for each setting that the channel stores, and the request fails with `400`.

In the Claude Tag API (beta, Claude Enterprise organizations only), `null` normally clears a setting so that it's inherited again. Two stored values can't be cleared this way, and trying returns `400`. One is the reply mode, which sets how Claude takes part in a channel. The other is an environment that's a restricted runner pool, which only some members may use and which an organization owner picks in claude.ai.

Because the API stores nothing from a request with a rejected setting, the other resets didn't happen either. The developer should leave those two values out and resend the rest, for example `settings={"instructions": None}` in the Python SDK.